Processing refunds and managing account changes autonomously was the goal Intercom had set as its next frontier, according to the Claude customer case study about the company. Such tasks involve taking action for a customer rather than only supplying information. Pedro Tabacof, Staff Machine Learning Scientist at Intercom, said the capability to handle complex workflows autonomously "will take us from 50% average resolution rates to potentially 80 or 90%." The product meant to carry out this work was Fin, Intercom's customer service AI agent, which is powered by Claude.